Pattern 3, titled "REST API + Meeting SDK Events (Client-Side In-Meeting)", is one of five patterns in the guide "Retrieve Meeting Details and Subscribe to Events". That guide ships with the partner-built Zoom plugin in the GitHub repository anthropics/knowledge-work-plugins. The pattern chains two of the plugin's skills in order, `zoom-rest-api` → `zoom-meeting-sdk`: the first retrieves the meeting's details, and the second joins the meeting in the browser and listens for events inside it.